**I'm writing a parser for browser tool calls from the Claude Messages API. Do the click, drag, mouse-button and tab-listing calls each have a different envelope?**

They share one. The tool use blocks for `left_click`, `left_click_drag`, `left_mouse_down`, `left_mouse_up` and `list_tabs` (types such as `BrowserLeftClickToolUseBlock` and `BrowserListTabsToolUseBlock`) all carry the same six fields:

- `type`, which is `"tool_use"`
- `id`, a string matching the pattern `^[a-zA-Z0-9_-]+$`
- `caller`, a `ToolUseCaller` showing which party invoked the call
- `input`, typed for the specific tool
- `name`, equal to the tool's name, such as `"left_click"`
- `toolset_name`, which is `"browser"`

Your parser can read `name` to decide which input type to expect, for instance `BrowserLeftClickDragInput` when the name is `"left_click_drag"`.